Describing a tool's inputs to Claude works identically in the Messages API examples for Microsoft Foundry and for Google Cloud (Google managed). Each input, such as `location` or `unit`, gets a `type` and a `description` under `properties`, and only `location` is listed in `required`. These sit in an object-typed `input_schema`, beside the tool's `name`, as one element of `tools`:

```json
{
  "name": "name",
  "input_schema": {
    "type": "object",
    "properties": {
      "location": {"description": "The city and state, e.g. San Francisco, CA", "type": "string"},
      "unit": {"description": "Unit for the output - one of (celsius, fahrenheit)", "type": "string"}
    },
    "required": ["location"]
  }
}
```